**Which IDs go in the URL when updating a service account's workspace role?**

Two, and both are strings. In the Claude API's beta Update Service Account Workspace Member endpoint, `workspace_id` is the ID of the workspace in which the role should change, and `service_account_id` is the ID of the service account whose role you are changing. The workspace comes first in the path and the service account comes last:

```
POST /v1/organizations/workspaces/{workspace_id}/service_accounts/{service_account_id}
```

The role itself is not part of the URL. It travels in the request body as `workspace_role`. The call also requires an OAuth access token with the `org:admin` scope; an Admin API key will not be accepted.